On Monday morning, an engineering manager wants a picture of what automated browser testing turned up while he was away. He would like to look through past runs, open one result, and see the problems found.

With Qlane, the Claude marketplace connector that runs an app and tests it in a real browser, five tools relate to reading runs and findings:

- `list_test_sessions`
- `get_test_session`
- `get_test_result`
- `get_qa_baseline`
- `list_defects`

A QA baseline, in Qlane's terms, explores the app and writes its test cases. For a test run, Qlane's listing says that a user can read each failed case with what went wrong, the steps to repeat it and its evidence. The manager asks in the conversation what the recent runs found and passes the failed cases to his engineers.